**Guarding uncommitted work before a hard reset**

Sofia habitually pastes her repository's status into the chat before letting Claude Code discard changes. In auto mode, where a classifier model reviews actions instead of her, Claude Code can gather that information itself. Before a command that would discard uncommitted work, such as `git reset --hard` or `rm -rf`, it can run `git status` and show the classifier whether staged, modified, or untracked work is present. The check reports untracked files even when her repository's git configuration sets `status.showUntrackedFiles=no`.

One result may surprise her. Under server-side classifier review, `git reset --hard` can be blocked on a clean working tree. After that block, the classifier can see the clean status and allow Claude's retry, so a first refusal there doesn't mean she has unsaved work.